**Why language server features may be missing in Claude Code**

If Claude has no code intelligence from a language server, check two conditions. In a cloud session, plugin language servers are never started by Claude Code. Elsewhere, a code intelligence plugin for your language has to be installed first. That plugin provides only the server's configuration, while installing the server binary is your job. The tool that stays inactive in cloud sessions, or until the plugin is installed, is the LSP tool.